Claude 3 Opus had near-perfect recall accuracy, according to Anthropic's Sourcegraph case study, which said this gave better results to developers using Cody, Sourcegraph's AI coding assistant. The reason the case study offered was that, with Claude 3 Opus, Cody could understand large amounts of code context without missing key information.